An unanswered tool ask can mask a budget pause in a multiagent Claude Managed Agents session. With one thread waiting on the ask and a second thread at `budget_reached`, the pending ask outranks the cap of the session budget. Responding works in the normal way, because settle events (those that resolve in-progress work, such as `user.tool_result`) still go through. What the session reports in this mixed state is `requires_action`.